**When creator details for a project document are null**

Creator information is not always available for a project document retrieved with `GET /v1/compliance/apps/projects/documents/{document_id}` in the Claude API's Compliance API. If the person's account was deleted, or if they no longer belong to an organization the key may read, the response holds null in its place. Otherwise it holds an object with a tagged `id`, such as `user_01WxYzAbCdEfGhJkMnPqRsTu`, and an `email_address`. Code should check for null before reading those two values from the field, which is named `user`.